The Claude Code JetBrains plugin works in IntelliJ IDEA, PyCharm, WebStorm, and other JetBrains IDEs. It provides interactive diff viewing and selection context sharing. Install it from the JetBrains Marketplace, then restart the IDE. The plugin requires the Claude Code CLI, which is installed separately. It works with a Claude subscription and also supports an Anthropic Console account and third-party providers.